A travel-planning agent began returning 400 errors after an upgrade from Claude Opus 5.5 to Claude Opus 5.6. Its loop runs the app's booking lookup, then sends back the result with an added line of text: "Keep suggestions under budget."

That extra text is the likely cause. The agent uses both client tools, such as the booking lookup that the app runs, and server tools, which run on the server side. Claude Opus 5.6 calls the two kinds together in one response more often than Claude Opus 5.5 does.

When a response combines server and client tool calls, the reply must hold `tool_result` blocks and nothing else. Any other content makes the Messages API request return a 400 error. The fix is to leave the budget reminder out of those replies.